**Q: How do I decide in my own code which Bash commands may run outside the Python Agent SDK sandbox?**

Write a `can_use_tool` handler that checks for `dangerouslyDisableSandbox`, the flag the model sets to request unsandboxed execution, and use a streaming prompt:

```python
import asyncio
from claude_agent_sdk import (
    query, ClaudeAgentOptions, PermissionResultAllow,
    PermissionResultDeny, ToolPermissionContext,
)

def is_command_authorized(command: str | None) -> bool:
    return False  # your own logic

async def can_use_tool(
    tool: str, input: dict, context: ToolPermissionContext
) -> PermissionResultAllow | PermissionResultDeny:
    if tool == "Bash" and input.get("dangerouslyDisableSandbox"):
        if is_command_authorized(input.get("command")):
            return PermissionResultAllow()
        return PermissionResultDeny(
            message="Command not authorized for unsandboxed execution"
        )
    return PermissionResultAllow()

async def prompt_stream():
    yield {
        "type": "user",
        "message": {"role": "user", "content": "Deploy my application"},
    }

async def main():
    async for message in query(
        prompt=prompt_stream(),
        options=ClaudeAgentOptions(
            sandbox={"enabled": True, "allowUnsandboxedCommands": True},
            permission_mode="default",
            can_use_tool=can_use_tool,
        ),
    ):
        print(message)

asyncio.run(main())
```

Approved commands get full system access. The handler sees only requests that reach it, so commands already approved by an allow rule like `Bash(curl *)` skip it. Before SDK 0.2.140, also register a `PreToolUse` hook that returns `{"continue_": True}`.